**`modelOverrides` for Microsoft Foundry deployment names**

`modelOverrides` is a `settings.json` entry that maps a model ID to a deployment name. It matters on Microsoft Foundry because Claude Code reads the model from the deployment name in your model variables. You can name each deployment with its model ID, such as `claude-opus-4-8`, or use this mapping. The entry below tells Claude Code that the deployment `team-opus-prod` serves Opus 4.8:

```json
{
  "modelOverrides": {
    "claude-opus-4-8": "team-opus-prod"
  }
}
```